**Q: Live transcription states handled in the Zoom plugin's Windows captions example?**

Four of them. The listener method `onLiveTranscriptionStatus` is called when the status of live transcription, the Zoom Meeting SDK's automatic speech-to-text feature, changes. In the Zoom plugin's Windows Meeting SDK example (anthropics/knowledge-work-plugins repository), it switches on an `SDKLiveTranscriptionStatus` value and logs a line for each case. `SDK_LiveTranscription_Status_Stop` means stopped, `SDK_LiveTranscription_Status_Start` means started, `SDK_LiveTranscription_Status_User_Sub` means the user subscribed, and `SDK_LiveTranscription_Status_Connecting` means connecting.

```cpp
switch (status) {
    case SDK_LiveTranscription_Status_Stop:
        std::cout << "Live transcription: STOPPED" << std::endl;
        break;
    case SDK_LiveTranscription_Status_Start:
        std::cout << "Live transcription: STARTED" << std::endl;
        break;
    case SDK_LiveTranscription_Status_User_Sub:
        std::cout << "Live transcription: USER SUBSCRIBED" << std::endl;
        break;
    case SDK_LiveTranscription_Status_Connecting:
        std::cout << "Live transcription: CONNECTING" << std::endl;
        break;
}
```